Consider a native MCP client that receives callbacks on local port 3000, uses the `authorization_code` grant with the `code` response type, and sets its token endpoint authentication method to `none`. It can publish this JSON at its HTTPS client ID URL:

```json
{
  "client_id": "https://app.example.com/oauth/client-metadata.json",
  "client_name": "Example MCP Client",
  "client_uri": "https://app.example.com",
  "logo_uri": "https://app.example.com/logo.png",
  "redirect_uris": [
    "http://127.0.0.1:3000/callback",
    "http://localhost:3000/callback"
  ],
  "application_type": "native",
  "grant_types": ["authorization_code"],
  "response_types": ["code"],
  "token_endpoint_auth_method": "none"
}
```

This is the sample Client ID Metadata Document given in version 2026-07-28 of the Model Context Protocol (MCP) specification.